The `dcf-model` skill in Anthropic's financial-services repository tells Claude to put a working formula in every cell of its sensitivity tables. Each formula takes the row header value (for example WACC, the weighted average cost of capital, at 9.0%) and the column header value (for example terminal growth at 3.0%), recalculates the full discounted cash flow (DCF) with those assumptions and returns the implied share price. A Python loop generates the formulas. Linear approximation shortcuts, placeholder text, notes about manual steps and empty cells are prohibited, so the tables are fully functional when the user opens the file.